**`ANTHROPIC_DEFAULT_MODEL`**

`ANTHROPIC_DEFAULT_MODEL=<alias|name>` chooses the model that new Claude Code sessions start on by default. It requires Claude Code v2.1.236 or later. A new session starts on the variable's model only when none of the following selects one:

- the `--model` flag
- `ANTHROPIC_MODEL`
- a `model` value in any settings file, including a choice saved with `/model`
- an organization default model